Impeachment material is section IV of the deposition outline template in `/deposition-prep`, a skill in the litigation-legal plugin of Anthropic's claude-for-legal repository. Its heading is marked "use if needed." It holds the prior statements and documents that the attorney can confront the witness with if the witness contradicts them.

```markdown
## IV. Impeachment material (use if needed)

[Prior statements / documents to confront with, if the witness contradicts]
```